Least privilege in an MCP tunnel deployment on Claude Platform (research preview) applies to the network and to the servers. On the network, the proxy and cloudflared should reach only the destinations listed in the tunnel's network requirements, enforced with NetworkPolicy on Kubernetes or host firewall rules on Docker Compose. On the servers, each MCP server should expose only the tools and data that its purpose requires.